Returning to the most recent session in VS Code, without ending up in an extra empty tab, is what two controls do as of Claude Code 2.1.336: the extension's Claude button and its status bar item. Someone who wants a fresh session can press the button while on a Claude tab, where it begins a new one.